The Message Batches API supports up to 300k output tokens when the beta header `output-300k-2026-03-24` is sent. Nine models are listed for it: Claude Opus 5.5, Claude Opus 5, Claude Opus 4.8, Claude Opus 4.7, Claude Opus 4.6, Claude Sonnet 5.5, Claude Sonnet 5, Claude Sonnet 4.6 and Claude Haiku 5.5. Claude Mythos 5 does not appear in that list.